A team lead reviewing a junior engineer's Claude Code plugin wants to know which conventions to hold it to. The `/plugin-dev:create-plugin` workflow in Anthropic's plugin-dev plugin lists the best practices it applies throughout all phases.

Four concern writing. Skill descriptions are in the third person, skill bodies use the imperative form, skill instructions are written for Claude rather than to the user, and trigger phrases are strong. One concerns portability: the plugin uses `${CLAUDE_PLUGIN_ROOT}`. Another is progressive disclosure, which means lean skills supported by references and examples. The last is security-first design, which the workflow spells out as HTTPS and no hardcoded credentials.

Reading the junior's files, the lead would flag a skill body addressed to the end user, an API key written into a configuration file, or a server connection that doesn't use HTTPS.